# How to combine pre-fetched and tool-returned search results (Python SDK)

The Claude Messages API accepts `search_result` blocks directly in a user message and inside a tool result, and one conversation can use both. With citations enabled, Claude cites either kind, and a single answer may draw on the two together.

1. Import the typed params from `anthropic.types`.
2. Define your search tool and pass it in `tools`.
3. Put the pre-fetched result and the question in the first user message.
4. Add the assistant turn containing the `tool_use` block.
5. Return the second result in a `tool_result` whose `tool_use_id` equals the `tool_use` block's `id`.

```python
from anthropic import Anthropic
from anthropic.types import (
    SearchResultBlockParam, TextBlockParam,
    ToolResultBlockParam, ToolUseBlockParam,
)

client = Anthropic()

tool = {
    "name": "search_knowledge_base",
    "description": "Search the company knowledge base for information",
    "input_schema": {
        "type": "object",
        "properties": {"query": {"type": "string", "description": "The search query"}},
        "required": ["query"],
    },
}

def result(source, title, text):
    return SearchResultBlockParam(
        type="search_result", source=source, title=title,
        content=[TextBlockParam(type="text", text=text)],
        citations={"enabled": True},
    )

call_id = "toolu_01A09q90qw90lq917835lq9"

response = client.messages.create(
    model="claude-opus-5-6",
    max_tokens=1024,
    tools=[tool],
    messages=[
        {"role": "user", "content": [
            result("https://docs.company.com/overview", "Product Overview",
                   "Acme Dashboard is a monitoring tool for distributed systems."),
            TextBlockParam(type="text",
                text="What does Acme Dashboard do, and what plans is it available on?"),
        ]},
        {"role": "assistant", "content": [
            ToolUseBlockParam(type="tool_use", id=call_id,
                name="search_knowledge_base",
                input={"query": "Acme Dashboard pricing plans"}),
        ]},
        {"role": "user", "content": [
            ToolResultBlockParam(type="tool_result", tool_use_id=call_id, content=[
                result("https://docs.company.com/pricing", "Pricing Plans",
                       "Acme Dashboard is available on the Starter plan at $10 per user per month."),
            ]),
        ]},
    ],
)
```

Both results enable citations, which is necessary because all search results in a request must share one citation setting. The tool-returned result is a `SearchResultBlockParam` placed in the `content` list of the `ToolResultBlockParam`.

In the citations that come back, `search_result_index` numbers the results by their position in the whole request. The overview is 0 and the pricing result is 1, even though the pricing result is the first item in its tool result.